**Q: I review trade studies and need to trace numbers. How does trade-study-report bring analysis results in, and does it recalculate anything?**

Step 2 of the trade-study-report skill in Claude for Manufacturing ingests the analysis results. Each result is mapped to its criterion and its option, and the source document is cited for every score. When the results come from a variant manifest output by the plugin's `design-space-explore` skill, the scores are read from each variant's `properties` and `analysis_results`. Two limits apply there. The skill tells Claude never to re-derive a number the manifest already computed, and never to re-run an analysis that trade-study-report itself doesn't perform.